A trial court litigator may need to research the law, study a judge or opposing counsel through analytics, vet an expert witness, or draft a motion grounded in real precedent. One Claude marketplace listing names all four of those tasks as things that its plugin enables. That listing belongs to Trellis, whose full name is "Trellis - Claude for Trial Court Litigators".